**Q: Inline image in a deployment's opening message, Anthropic Terraform provider. Which fields?**

Two strings under `initial_events.user_message.content.image.source.base64` in the `anthropic_beta_deployment` resource. Put the Base64-encoded image data in `data`, and put the image's MIME type in `media_type`. The schema lists "image/png", "image/jpeg", "image/gif" and "image/webp" as examples of that MIME type, and it marks both fields as optional. The content block below would sit in the `content` list of a `user_message`, one of the initial events sent to each session right after it is created:

```terraform
{
  image = {
    source = {
      base64 = {
        data       = var.image_base64
        media_type = "image/png"
      }
    }
  }
}
```